`webinar:delete:panelist` is the granular OAuth scope for Zoom's "Remove all panelists" webinar endpoint, according to the scopes reference in the Zoom plugin, a partner-built Claude plugin in Anthropic's knowledge-work-plugins repository. The endpoint follows the usual three-variant layout of that reference, so it is also listed with `webinar:delete:panelist:admin` and with `webinar:delete:panelist:master`.